**I got blocked in claude.ai in my browser. My instinct is to paste a cleaned-up version underneath. Good plan?**

Edit instead. The block came from Inference hooks, a Claude Enterprise feature that sends the whole conversation to your organization's AI security server for a verdict. A corrected copy sent as a new message leaves the denied one in that conversation, where it can trigger another denial. In claude.ai, which includes Claude Desktop and the mobile apps, go back and edit the denied message, or an earlier one.

Watch the attachments while you do it. On the web and in Claude Desktop, an edit resends the message's attachments unless you remove them, so take out any file that held the denied content. Opening a new chat also works.